The plugin-dev agent-development skill lists what a good system prompt for a Claude Code plugin agent contains. The system prompt is the Markdown body of the agent file and defines the agent's behavior. By the skill's account it should be specific about responsibilities, provide a step-by-step process, define the output format, include quality standards and address edge cases, all in under 10,000 characters. The matching warnings are against being vague or generic, omitting process steps, leaving the output format undefined, skipping quality guidance and ignoring error cases.